Headless agent execution was the capability that caught Dexter Horthy's attention. "When the Claude Agent SDK launched with Opus 4 and Sonnet 4, enabling headless agent execution, we knew this was going to be a big deal," he said in Anthropic's November 2025 article. His team was exploring new product ideas in that period and, by his account, built all of those experiments using Claude Code. The team was HumanLayer's.